**Running your own task on a time-aware agent team**

No task is built into the Claude Cookbook notebook "Multi-agent teams under latency pressure and budgets" (Python, Messages API), so you supply the tools, system prompts and questions for its lead-and-helpers team. The shared clock and the time-matters sentence carry over unchanged, which means retaining `TeamClock`, `clock_line`, `stamp_elapsed` and `TIME_MATTERS`. Your material goes into the lead and helper system prompts, the question, `TASK_TOOLS` and `make_task_handlers`. Each helper picks these up through arguments of its `run_agent` call:

```python
system=HELPER_SYSTEM.format(name=h),
tools=[*TASK_TOOLS, SEND_MESSAGE, WAIT_FOR_MESSAGE],
dispatch=task_handlers,
```